**Lab notebook: predicting `ant` output before pressing Enter**

A study exercise for the Anthropic CLI, `ant`: write down what a Claude API command should print, then explain it from the rules. Agents, used throughout, are a beta resource.

**Trial 1.** Typed at a terminal:

```sh
ant beta:agents list --transform '{id,name,model}'
```

*Naive guess:* indented JSON with three fields, since `auto` is the default `--format`. *Rule:* with `--format` omitted at a terminal, list and retrieve commands launch `explore`, the interactive TUI (`stream` does so too before `ant` 2.17.0). For lists and streams it pays no attention to `--transform`, `-r` or `--max-items`.

**Trial 2.** The same command plus `--format json`. The transform now applies. Its GJSON path, an expression selecting fields, runs on every agent individually.

**Trial 3.** The same command plus `--format raw`. The target changes: the path is evaluated against the whole page, so a path written for one agent is now aimed at the envelope around the items.

**Trial 4.** The same command plus `--format yaml`, inside a script. The shape depends on the version, because list and stream output in YAML becomes one YAML list in 2.17.0. A script should read `--format jsonl` for both.

**Trial 5.** Watching a live `stream` by eye. `--format yaml` with no `-r` displays the events as they come in.

**Margin note.** The full set of `--format` values is `auto`, `json`, `jsonl`, `yaml`, `pretty`, `raw` and `explore`.